Tomasz, a build engineer, wrote a Claude Code mod that stops a costly deployment script, yet the script still ran one afternoon. His hook watched only the Bash tool, and Claude had started the command another way.

Claude can run shell commands with either the Bash tool or the Monitor tool, so a `tool.call` hook that blocks a command has to name both in its matcher, the filter passed as the second argument to `on`:

```javascript
on('tool.call', { tool: ['Bash', 'Monitor'] }, hook)
```

An array in a matcher matches any value in it. Tomasz also has colleagues on Windows. Whenever anyone runs the mod on Windows, or with the PowerShell tool turned on, `'PowerShell'` belongs in the list as well:

```javascript
on('tool.call', { tool: ['Bash', 'Monitor', 'PowerShell'] }, hook)
```

In both lines, `hook` is his function that refuses the script.